After proofreading a beta string several times and finding nothing wrong, a developer may still see the Claude API reject the request. Spelling is only one of the conditions. If the organization behind the request lacks access to that experimental feature, the API responds exactly as it would to a made-up name. Retyping the value won't help in that case, since the name was already correct. The response in both cases is the `400` error of type `invalid_request_error` raised for the `anthropic-beta` header.